**Claude as the author of your tool schema**

Claude can generate the JSON schema for a tool function, so the schema does not have to be written from scratch. A tool schema is the definition that tells Claude which arguments a function expects. The process is:

1. Copy the tool function.
2. Ask Claude to write a JSON schema for tool calling.
3. Include Anthropic's tool use documentation as context.
4. Let Claude produce a properly formatted schema that follows best practices.

Afterwards, copy the generated schema into your code file.